**Textbook passage: where an upgrade can change behavior**

An upgrade can change behavior at three layers of a Claude Platform integration: the client library, the request headers, and the infrastructure code. Releases from mid-December 2026 supplied an example of each.

*The library.* The Rust SDK for the Claude API reached public beta on December 16, 2026, and was installed with `cargo add anthropic`. Its version was below 1.0, and until 1.0 a minor release could contain breaking changes. A small step in the version number was therefore no guarantee of compatibility.

*The headers.* A beta header is a request header that opts in to a beta feature. Two became unnecessary that week. The Plugins API stopped requiring `ce-plugins-2026-09-01` on December 14, 2026, and the telemetry destinations API of OpenTelemetry export stopped requiring `telemetry-destinations-2026-08-11` on December 16, 2026. A Plugins API request that omitted its header had to include a valid `anthropic-version` header.

The plugins header also controlled the spelling of `content_scan.reason`, a field in a plugin's content scan result. SDK and `ant` CLI releases that sent the header received hyphens (`credential-exposure`), and requests without it received underscores (`credential_exposure`). Comparisons on that field need a check before an upgrade. One comparison can accept both spellings:

```python
def is_credential_exposure(reason: str) -> bool:
    return reason.replace("-", "_") == "credential_exposure"
```

*The infrastructure code.* Anthropic's Terraform provider release reported on December 15, 2026 turned some arguments and attributes into objects. Setting one as a string halted `terraform plan`. Comparing one with a string raised no error at all, yet could lead Terraform to change, destroy, or create resources. The provider's changelog holds the full list and the steps.